Priya administers Claude Tag for a logistics company. A colleague handed her a finished bundle of instructions for the warehouse tools, and she doesn't want to create a GitHub repository just to get it in front of Claude. She can upload it as a plugin archive, which is the alternative to syncing a skills repository from GitHub. A plugin is a package of one or more skills, and a skill is a set of instructions for using a tool or following a process.

In **Organization settings > Plugins & skills**, Priya clicks **Add** and chooses **Upload a plugin**. Some organizations see a different layout: if the settings list **Policy** as its own page, she opens **Plugins** instead, clicks **Add plugins**, and chooses **Upload a file**. The uploaded plugin lands in the organization's catalog and still has to be attached before channels can use it.